For someone who wants legal research reports in Claude with citations placed inline and linked to their sources, the Claude marketplace on claude.com lists a plugin built for that job. The listing describes its output as comprehensive Westlaw Deep Research reports, and it names two bodies of material that the citations point to: Westlaw and Practical Law. That plugin is called CoCounsel Legal, and its marketplace page offers an "Add to Claude" option.